Boris Cherny, creator of Claude Code at Anthropic, said in the Ramp episode of Office Hours that he keeps a set of tests he gives every model when it comes out. According to him, no earlier model was able to do all of them, and Fable was "the first model that just did all the things." When Fable struggled, he used a dynamic workflow, an arrangement in which Claude orchestrates a bunch of subagents.